Security, legal, and compliance teams often need to audit what happened in their Claude organization, retrieve or delete content, or pass events along to other tools they run. Doing that work from code is the purpose of the Compliance API. Both Claude Console customers and Claude Enterprise customers can use it to read their organization's Activity Feed programmatically.